For a test run with limited iterations, a cap of three can be placed on the agent in Anthropic's long-running coding quickstart:

```bash
python autonomous_agent_demo.py --project-dir ./my_project --max-iterations 3
```

Leaving off the final flag gives the ordinary quick-start command, `python autonomous_agent_demo.py --project-dir ./my_project`. Both commands start the Autonomous Coding Agent Demo, which is found in the `autonomous-coding` folder of the claude-quickstarts repository on GitHub.